**Q: Our MCP server builds skill files on demand and some are slow. When Anthropic scans a skill, is there a timeout per file or overall?**

The limit is overall. For a skill that Anthropic scans, your MCP server must return all of the skill's listed files in less than 55 seconds in total, so add up the time across every file in the entry's `resources`.

Scanning applies to skills served through the Skills extension from directory connectors, and from custom connectors in Enterprise organizations that have security scanning turned on. The scan fetches the files when Claude tries to load a new version of the skill. Claude Code skips this limit for a server added with `claude mcp add`, so time the fetches yourself.